External origins are blocked by default for an MCP app widget, so any that it needs must be declared. The place to declare them is `csp.{connectDomains, resourceDomains, baseUriDomains}` under `_meta.ui` on the widget's resource, while `frameDomains` is for now restricted in Claude. Removing the outer card border that the host draws on mobile is also a resource-level setting, done with `prefersBorder: false`. These Claude host specifics are listed in the `build-mcp-app` skill of Anthropic's `mcp-server-dev` plugin.